Nothing in the cluster renews the server certificate when an MCP tunnel (research preview, Claude Platform) is installed by Helm in manual mode. The operator issues each replacement certificate, and doing so takes the private key of the CA generated during installation, so that file, `data/ca.key`, needs durable and secure storage. The reason lies in one chart value: besides stopping the setup component and every API call the chart would make, `setup.enabled: false` leaves out the cert-renew CronJob.